For months, every upload of a construction firm's estimating plugin reached staff on its own. Today's upload succeeded, the plugin was never pinned to a version, and `served_version_id` still shows an older ID.

This is a rare case in the Claude Enterprise Plugins API: an upload to an unpinned plugin is stored without being served. It can happen while a version saved in claude.ai waits for its content scan. The developer can serve the upload by choosing it, here with the Anthropic Python SDK and a `write:plugins` key:

```python
client = anthropic.Anthropic()

plugin = client.organization.plugins.update(
    "plugin_01Hq3vX8kZcN2mB7pR4tY9wL",
    served_version_id="pluginver_01Jd5sK2nQ8wE4rT6yU1iO3p",
)
```

That request also pins the plugin, and a pinned plugin cannot be unpinned through the API or in claude.ai. Later uploads will stay stored until someone chooses them, so the firm's pipeline would need a promotion step from then on.